A solo developer runs a customer-support chatbot in production and spends her day in a coding assistant. Every time she wants to check how the bot is behaving, she switches to a separate monitoring tool, and she would like to see that data where she already works.

Raindrop, a listing in the Claude marketplace with the tagline "Monitor your Agent", addresses this. It provides an MCP server (MCP is the protocol that connects an assistant to outside tools and data), and according to Raindrop that server puts her whole Raindrop org in her coding assistant.

To set it up, she opens the listing at claude.com/marketplace/plugins/raindrop-ai and uses its "Add to Claude" link. Her coding assistant can then call the server's tools against her Raindrop organization.